**Q: I just finished writing a skill with the skill-creator plugin. What actually decides whether Claude picks it up, the instructions in the body or something else?**

According to the skill-creator skill in Anthropic's claude-plugins-official GitHub repository, the primary mechanism is the description field. It sits in the frontmatter of the skill's SKILL.md file, the block at the top that also holds the skill's name. The skill-creator skill calls that field "the primary mechanism that determines whether Claude invokes a skill." For that reason it instructs Claude, after creating a new skill or improving an existing one, to offer to optimize the description for better triggering accuracy, meaning that the skill gets invoked on the requests it was built for and left alone on others.